Cowork's OpenTelemetry logging and Claude Code monitoring are the two OpenTelemetry-based alternatives to the Compliance API session endpoints, one for Cowork and one for Claude Code. They push data to an OTLP collector, and the organization runs the collector and the storage itself. For retrieving session content, Anthropic's recommendation is the Compliance API, whose session endpoints are Anthropic-hosted, are queried over HTTPS and are available only to Claude Enterprise organizations.